**Updating `run_tool` for the batch tool**

`run_tool(tool_name, tool_input)` is the main tool routing function in the Python example from the Claude Academy course "Claude with Google Cloud's Vertex AI". It matches the tool name that Claude requested to the function that implements it. Supporting `batch_tool`, a tool that accepts a list of other tool calls, requires one new branch beside the existing ones. That branch calls `run_batch`, which executes each invocation in the list.

```python
def run_tool(tool_name, tool_input):
    if tool_name == "get_current_datetime":
        return get_current_datetime(**tool_input)
    elif tool_name == "add_duration_to_datetime":
        return add_duration_to_datetime(**tool_input)
    elif tool_name == "set_reminder":
        return set_reminder(**tool_input)
    elif tool_name == "batch_tool":
        return run_batch(**tool_input)
```